Rows from a spreadsheet of sample dialogues feed a Ruby trainer for call-center staff. Each row becomes a hash that is handed to a message constructor, and a few rows have an empty speaker column.

Ruby SDK v2, for Claude API version `2026-10-21`, tightens `Anthropic::MessageParam.new` in ways that touch this importer. The method takes keywords only, so a hash must be expanded with `**`. It returns an instance of the class for `role:`, and it raises `ArgumentError` when `role:` is missing or is not one of the three roles: user, assistant, and system. The rows with no speaker need one before import.

```ruby
Anthropic::MessageParam.new(**hash)
```

Where the speaker is known in advance, the role class can be built directly, without `role:`:

```ruby
Anthropic::UserMessageParam.new(content: "Hello, Claude")
```